The ICD-10-CM Coding Skill is aimed at payers and providers and turns clinical notes into claim-ready ICD-10-CM diagnosis codes. It is installed as part of the Claude for Healthcare plugin from the anthropics/healthcare repository. Installation takes two commands, the first adding the marketplace and the second installing the plugin:

```
/plugin marketplace add anthropics/healthcare
/plugin install healthcare@healthcare
```